"Tool, skill, or subagent? Decomposing an agent that outgrew its prompt" is the title of a session at Code w/ Claude 2026. The session takes up a design question for people who build agents: when a given piece of an agent's logic belongs in a tool, when it belongs in a skill, and when it belongs in a subagent. Its title names those three options and the situation that prompts the choice, an agent that has grown beyond its prompt.